Before moving to another project, Dmitri has to hand a long Claude Code shortcut to a colleague who has never opened it. He wants to leave behind what he knows about how it is built and what remains unfinished.

For that purpose the plugin-dev plugin's command-development skill shows a MAINTENANCE NOTES template, an HTML comment placed in the slash command file. It has seven headings: CODE STRUCTURE (line ranges and their purpose), DEPENDENCIES, PERFORMANCE, SECURITY CONSIDERATIONS, TESTING, FUTURE IMPROVEMENTS (TODO items) and RELATED FILES. An excerpt from the sample:

```markdown
<!--
MAINTENANCE NOTES:

CODE STRUCTURE:
  - Lines 1-50: Argument parsing and validation
  - Lines 51-100: Main processing logic

FUTURE IMPROVEMENTS:
  - TODO: Add support for TOML format

RELATED FILES:
  - lib/parser.sh: Shared parsing logic
-->
```

The skill treats comments as the place for implementation details meant for maintainers. Dmitri completes all seven headings, and his colleague finds them on opening the file.